**Pyright LSP: install count**

Pyright LSP is a Claude marketplace plugin that integrates Pyright, Microsoft's Python static type checker, into Claude Code as a language server for type checking and code intelligence. Its marketplace listing showed 109,778 installs. The number appeared under the label "Installs", next to a "View source" link for the plugin's source, and the page gave no date for the count.